**Auto-install** and **Members choose** are the install behaviors for plugins on the **Plugins** card in the Claude for Government admin portal, and each plugin on the card has one of them. **Auto-install** puts the plugin on every member's Claude Desktop without the member doing anything. **Members choose** offers the plugin instead, and members install it themselves from their organization's plugins in Claude Desktop. An administrator changes the behavior by setting it on the plugin's row and saving the change.